**Configuring Claude Code directly on a Claude Desktop on 3P device**

An administrator isn't limited to the Claude Desktop on third-party (3P) profile when configuring the Claude Code engine behind Code sessions. On Windows, a registry policy can go under `HKLM\SOFTWARE\Policies\ClaudeCode`. The operating system can deliver a configuration profile meant for Claude Code. A file named `managed-settings.json` is another route. Server-managed settings are a fourth, on the condition that the inference provider is the Claude API. Whichever route is used, Claude Code takes the result as the administrator policy, and together these are known as Claude Code's own managed settings.